`tkey_` is the prefix of tag key IDs, and those IDs are all that the `claude_chat_tags_updated` activity in the Compliance API's Activity Feed gives about the tags that changed on a Claude Enterprise chat. The activity never contains the text of a key or any tag value. Resolving an ID to its text is a separate request: get the tag key by its ID, authenticated with an Enterprise Admin API key that holds the `read:project_tags` scope.